Getting a discounted retry after a Claude model refuses a request takes an opt-in before the refusal happens, because fallback credit is still in beta and the first request has to carry the beta as well as the retry. Adding it only to the second call does not meet the requirement. In the Python SDK, each of the two `client.beta.messages.create` calls on the Messages API takes this argument:

```python
betas=["fallback-credit-2026-07-01"]
```

The string inside the list, `fallback-credit-2026-07-01`, is the name of the beta header.